**Q: Could someone paste a basic working example of asking Claude a question via Google Cloud's Vertex AI in Python? I learn better from code than from explanations.**

This example uses the Anthropic Python SDK, installed with its `[vertex]` extra, and its Vertex AI client, `AnthropicVertex`:

```python
from anthropic import AnthropicVertex

client = AnthropicVertex(region="global", project_id="your-project-id")
model = "claude-haiku-4-5@20251001"

message = client.messages.create(
    model=model,
    max_tokens=1000,
    messages=[
        {
            "role": "user",
            "content": "What is quantum computing? Answer in one sentence"
        }
    ]
)
```

Swap `"your-project-id"` for your real Google Cloud project ID before running it. The request names the model, caps the response at 1000 tokens and sends one user message. The result is stored in `message`, and `message.content[0].text` gives you the generated text.